**Worked example: the api-doc skill**

The skills reference of claude-automation-recommender, in the claude-code-setup plugin for Claude Code, includes a sample custom skill named api-doc. It applies a YAML template to generate consistent API documentation. Its directory, `.claude/skills/api-doc/`, holds `SKILL.md` and `openapi-template.yaml`. The `SKILL.md` reads:

```yaml
---
name: api-doc
description: Generate OpenAPI documentation for an endpoint. Use when documenting API routes.
---

Generate OpenAPI documentation for the endpoint at $ARGUMENTS.

Use the template in [openapi-template.yaml](openapi-template.yaml) as the structure.

1. Read the endpoint code
2. Extract path, method, parameters, request/response schemas
3. Fill in the template with actual values
4. Output the completed YAML
```

The frontmatter, the YAML settings at the top, uses two fields. The `description` follows the pattern the reference gives for that field: it states what the skill does and when to use it. The other fields available to a skill, `disable-model-invocation`, `user-invocable`, `allowed-tools` (which restricts tool access), `context` and `agent`, are left out.

Skills can be invoked by Claude automatically when relevant or by users typing `/skill-name`, and api-doc sets nothing that closes either route. The endpoint to document comes in through `$ARGUMENTS`.

A Markdown link points Claude to the bundled template. Claude is told to read the endpoint code, pull out the path, method, parameters and request and response schemas, put those actual values into the template, and output the finished YAML.